`anthropicaws.NewClient(ctx, cfg)` constructs an Anthropic Go SDK client for Claude Platform on AWS, which the SDK supports in beta. The `cfg` argument is an `anthropicaws.ClientConfig` value. For the workspace, set `WorkspaceID` on that config or set the `ANTHROPIC_AWS_WORKSPACE_ID` environment variable. The package is imported with an alias:

```go
import anthropicaws "github.com/anthropics/anthropic-sdk-go/v2/aws"
```